A developer who already has a Claude API key and wants the shortest path to a working `ant` command needs just one setting. The Anthropic CLI (`ant`) looks in the environment for a key, so placing the key there is enough to authenticate. The variable it reads for this purpose is named `ANTHROPIC_API_KEY`.

```sh
ANTHROPIC_API_KEY="your-api-key" ant models list
```